**Why `{ "success": true }` is the wrong reply to Zoom**

Returning `{ "success": true }` from a webhook endpoint does not satisfy Zoom when it validates the URL. The endpoint has to send back an object with `plainToken` alongside `encryptedToken`, the latter being an HMAC-SHA256 hash, as in this example with placeholder values:

```javascript
{
  "plainToken": "xyz123",
  "encryptedToken": "hmac_sha256_hash"
}
```

The Zoom plugin's Team Chat troubleshooting guide, published in Anthropic's knowledge-work-plugins repository, lists this problem as "URL Validation Fails" and names an incorrect response format as its cause.